Order matters when moving Claude API resource management into GitHub Actions. Step one happens on your own machine, where an initial apply produces the lockfile. Step two is committing that file so Git tracks it. Only then should the workflow be enabled. The reason lies in the job's final step, which picks up changes to a tracked lockfile but never adds one that Git doesn't know. The file is `claude-lock.json`, and the command that writes it is the `ant` CLI's `ant apply`.